**Testing the full MCP flow by asking about a document**

Asking "What is the contents of the report.pdf document?" exercises the whole MCP path in the Python project of the Claude Academy course "Claude with Amazon Bedrock". Four steps are expected: the MCP client supplies the tool list to Claude, Claude picks the `read_doc_contents` tool, the client runs it on the MCP server, and Claude answers after the document's contents come back. The question is put to the main application, launched through `main.py`:

```bash
uv run main.py
```